`completed`, `stopped` and `error` are the current values of `result.type`, which Claude Managed Agents (beta) sends on `workflow_run.status_ended` when a dynamic workflow run ends. Branch on this field before reading anything else. `completed` reports that the workflow finished, which isn't proof that the work passed. `stopped` covers two causes without naming which one applied: the agent stopped the run, or the session was archived. `error` means that the run couldn't finish. More values may be added, and a client should handle one it doesn't know as a run that ended some other way.